**Decision Guide: Using the PostHog Plugin with Claude Code**

A team adopting the PostHog plugin for Claude Code has three questions to settle. The starting point is to install it with `claude plugin install posthog` and then authenticate via OAuth by running `/mcp`.

**Where is the PostHog instance hosted?**

- On PostHog's EU Cloud, the user can append `?region=eu` to the MCP (Model Context Protocol) URL.
- On a self-hosted instance, the `POSTHOG_BASE_URL` environment variable provides the support.

**Should Claude Code sessions be captured?**

The plugin is able to capture Claude Code sessions to PostHog LLM Analytics, and doing so is optional.

**Which command fits the task?**

Twelve slash commands come with the plugin, and seven of them match these common needs:

- To manage feature flags, use `/posthog:flags`.
- To run an analytics query, use `/posthog:insights`.
- To work on an A/B test, use `/posthog:experiments`.
- To debug, use `/posthog:errors`.
- To administer dashboards, use `/posthog:dashboards`.
- To work with user surveys, use `/posthog:surveys`.
- To track AI usage, use `/posthog:llm-analytics`.

LLM analytics appears in both the second and third questions. Optional session capture sends Claude Code sessions to PostHog LLM Analytics, while `/posthog:llm-analytics` is the plugin's slash command for AI usage tracking.